An operations director at a manufacturer needs a model for demanding analysis that takes careful reasoning, and her board wants some outside measure of quality. Anthropic's answer, in its July 24, 2026 article "Claude models explained: choosing the best model for your use case," points to Opus, which it called its powerful model class for reasoning-intensive enterprise tasks. For evidence, Anthropic said Opus models consistently rank among leading models on key industry benchmarks, which are sets of pre-determined tasks with known solutions. It named two examples: GDPval-AA, for knowledge work, and Terminal-Bench 2.1, for agentic coding. The first matches the director's analysis work, and the second is the one her software team would look at.